On a shared drive at a land-surveying firm sits a directory with a how-to document, a script that converts field measurements, and a report template. A developer wonders whether Claude can take on that whole bundle instead of receiving pieces of it copied into prompts.

Claude Platform has a feature with this shape. An Agent Skill is an organized folder of instructions, scripts, and resources that extends Claude's capabilities. The Claude API offers two kinds. Pre-built Skills come from Anthropic and include `pptx`, `xlsx`, `docx`, and `pdf`. Custom Skills are ones the developer uploads through the Skills API.

The surveying bundle fits the custom route: upload it, then reference it in the `container` parameter of a Messages API request. For general spreadsheet output, Anthropic's `xlsx` Skill is already available. Either kind needs the code execution tool in the request's `tools` array.